At a print shop, the floor manager clicks "approve" on the agent's request to queue a poster job, yet the printer never starts. The developer's code sent the approval and then did nothing further.

Approval and execution are separate steps for custom tools in Claude Managed Agents (beta header `managed-agents-2026-04-01`). A custom tool is one that the client runs. Answering a paused `agent.custom_tool_use` event with `allow` permits the call but does not execute it. The shop's code still has to queue the job and report the output.

Both events are posted to `/v1/sessions/$SESSION_ID/events`. First comes the confirmation:

```json
{"events": [{"type": "user.tool_confirmation", "tool_use_id": "sevt_abc123", "result": "allow"}]}
```

The client then runs the tool and sends the result:

```json
{"events": [{"type": "user.custom_tool_result", "custom_tool_use_id": "sevt_abc123", "content": [{"type": "text", "text": "Poster job queued."}]}]}
```